# Decision guide: which URL and credentials create a Managed Agents deployment?

Create Deployment, part of the Managed Agents beta, can be called through three routes. Choose by where your access to Claude lives.

**You call the Claude API directly.** Post to `https://api.anthropic.com/v1/deployments` and authenticate with `Authorization: Bearer $ANTHROPIC_API_KEY`. Anthropic's example for this route names no workspace.

**You use Claude Platform on AWS.** Post to `https://aws-external-anthropic.$AWS_REGION.api.aws/v1/deployments`. AWS SigV4 request signing takes the place of an Anthropic API key, and the workspace travels in a header. These are the curl options involved:

```bash
--aws-sigv4 "aws:amz:$AWS_REGION:aws-external-anthropic" \
--user "$AWS_ACCESS_KEY_ID:$AWS_SECRET_ACCESS_KEY" \
-H "x-amz-security-token: $AWS_SESSION_TOKEN" \
-H "anthropic-workspace-id: $ANTHROPIC_AWS_WORKSPACE_ID"
```

**You use Google Cloud (Anthropic managed).** Both the project and the workspace ID belong in the URL path, and the bearer token comes from gcloud:

```bash
curl https://claude.googleapis.com/v1/projects/$ANTHROPIC_GOOGLE_CLOUD_PROJECT/locations/global/workspaces/$ANTHROPIC_GOOGLE_CLOUD_WORKSPACE_ID/invoke/v1/deployments \
    -H "Authorization: Bearer $(gcloud auth application-default print-access-token)"
```

**What stays fixed.** Whichever route you pick, the examples send an identical JSON body and these headers:

```bash
-H 'Content-Type: application/json' \
-H 'anthropic-version: 2026-10-21' \
-H 'anthropic-beta: managed-agents-2026-04-01'
```

The choice therefore affects three things only: the URL, the authentication method and the place where the workspace is identified. A body that describes an agent, an environment, initial events and a schedule can move between the direct Claude API, AWS and Google Cloud examples without edits, and the Managed Agents beta header moves along with it.